Switching models in Claude Code, for example with `/model`, recomputes the entire request. The prompt cache, which stores recently processed request content for reuse, is separate for each model, so identical content gets no cache hits on the newly selected one. The user sees a one-time turn that is slower and more expensive, after which the new prefix is cached.